**Q: Scopes for basic region management in Zoom Contact Center? List, get, create, update, delete.**

The Zoom plugin for Claude, a partner-built plugin in Anthropic's knowledge-work-plugins repository, gives these in its granular OAuth scopes reference:

| Endpoint | Scope |
|---|---|
| List regions | `contact_center:read:list_regions:admin` |
| Get a region | `contact_center:read:region:admin` |
| Create a region | `contact_center:write:region:admin` |
| Update a region | `contact_center:udpate:region:admin` |
| Delete a region | `contact_center:delete:region:admin` |

Look closely at the update row. The reference spells the action `udpate`, not `update`, unlike scopes such as `contact_center:update:role:admin` for Update a role. Listing regions also has its own resource name, `list_regions`, distinct from the `region` resource used for getting, creating, updating and deleting.